Before adding pictures to a Claude API request, a developer can check whether the chosen model accepts them. Four Mythos models do: `claude-mythos-preview`, `claude-mythos-5`, `claude-mythos-5-1` and `claude-mythos-5-2`. So do three Fable models (`claude-fable-5`, `claude-fable-5-1`, `claude-fable-5-2`) and two Haiku models (`claude-haiku-4-5-20251001`, `claude-haiku-5-5`). The Sonnet entries are `claude-sonnet-4-6`, `claude-sonnet-5`, `claude-sonnet-5-5` and `claude-sonnet-5-6`. Opus has seven: `claude-opus-4-5-20251101`, `claude-opus-4-6`, `claude-opus-4-7`, `claude-opus-4-8`, `claude-opus-5`, `claude-opus-5-5` and `claude-opus-5-6`. Together they make up the supported models for Claude's vision feature.